**EFS membership and your customer-owned bucket**

Enterprise Frontier Safeguards (EFS), in beta on Claude Platform, stops applying to a workspace once that workspace quits sending Sealed Safety Data to your bucket. Giving up a customer-owned Amazon S3 bucket therefore takes those workspaces out of EFS. The work runs in a set order: take the bucket off each workspace, hold on to it while it drains, and remove Anthropic's access only at the end.